**Q: Claude's Code Review runs on our GitHub pull requests, and I want our own CI to block merges or post a summary based on what it found. Is there anything machine-readable?**

Yes. Code Review, the managed service that reviews pull requests in repositories where your Claude organization has turned it on, posts a check run named `Claude Code Review`. The first line of that check run's Details text (the `output.text` field) is called the severity line. It is an HTML comment holding a JSON count of findings per severity level:

```text
<!-- code-review-severity: {"nit":1,"normal":2,"pre_existing":0} -->
```

Your CI can read those counts to gate a merge or post a summary. If you write your own parser, take the counts from the first line only, because later lines can include file names from the pull request.